A procurement manager receives a vendor's data contract with a vague opening clause: the vendor will "handle data as needed." He suspects basic details are missing but cannot say which.

The DPA Review Checklist in the compliance-check skill of Anthropic's legal plugin is meant for reviewing a Data Processing Agreement or Data Processing Addendum (DPA). Under GDPR Article 28 it lists five required elements:

- Subject matter and duration: a clearly defined scope and term of processing.
- Nature and purpose: what processing will occur and why.
- Type of personal data: the categories being processed.
- Categories of data subjects: whose personal data it is.
- Controller obligations and rights: the controller's instructions and oversight rights.

He can compare the draft against each item and send the gaps to the legal team. The skill does not provide legal advice, and qualified legal professionals should review its assessments.